Checking the quality of a single-cell RNA-seq dataset, picking out and filtering its low-quality cells, and producing the standard quality control visualizations does not have to begin with code written from scratch. Claude can do this work once it has the right skill. People who need a quick data quality assessment of this kind add the single-cell-rna-qc skill.